The overtime rules of the payroll-prep skill in Anthropic's Small Business plugin defer to the business owner on two edge cases. In states with daily overtime, the owner's rule wins; if the owner has not stated one, weekly overtime is applied and that choice is stated explicitly. For a shift that crosses midnight, the hours belong to the day the shift started, unless the owner's policy differs.